Approval without setup is what Anthropic asks of a Claude Platform vendor that wants its customers to apply for zero data retention (ZDR) on Covered Models. The vendor's own company has to be approved for a particular program, yet it doesn't have to set that program up, and its acceptance of the Platform Zero Data Retention terms may come before the approval does. The program is Enterprise Frontier Safeguards.